**We added an agent to `workflows.predefined_agents`, and now sessions in our `limited` environment won't start. What's the connection?**

Look at the MCP servers that the new agent declares. With a `limited` environment in Claude Managed Agents (beta), session creation checks the host of every MCP server declared by the session's agent and by each agent listed in `subagents.predefined_agents` or `workflows.predefined_agents`. If any of those hosts is missing from `allowed_hosts`, the request fails with a 400 error.

You have two fixes. Add the new server's host to `allowed_hosts`; for an agent that declares `https://api.githubcopilot.com/mcp/`, that host is `api.githubcopilot.com`. Alternatively, set `allow_mcp_servers` to `true` in the environment's networking, which turns this check off.